**`tools` is replaced, never merged**

`tools` (`Tools` in the C# and Go SDKs) is overwritten in full by both kinds of update in Claude Managed Agents (beta): the agent update and the session tools update. Either request must therefore contain every entry you want to keep, including the toolset and each custom tool. The two updates differ in reach. Changing the agent affects only sessions created afterward. A session that already exists is tightened by updating that session's tools directly, and the session has to be `idle` when you do so.